# Worked example: five controls in one Security posture comparison

A daily run compares one organization's stored Activity Feed attestation activities with a response from the Claude Compliance API's Security posture endpoint. It selects activities whose `organization_uuid` equals the response's `organization_id`; the activity's own `organization_id` carries an `org_` prefix and would not match. It joins `controls[].id` to each activity's `control`. Timestamps are compared as times, never as strings.

**First control.** The newest activity is `renewed` with `accepted_risk`, and its `created_at` equals `attestation.attested_at`. The entry has a `null` `state`, which the decision table reads as `in_force`, and `status` `failed_check_accepted_risk`. That status pairs with `accepted_risk`, as `attested_accepted_risk` also would. Verdict: Match.

**Second control.** The newest activity is `attested` with `completed`, times are equal, and `state` is `in_force`, but `status` is `attested_accepted_risk`. An in-effect `completed` activity pairs with `attested_completed`. Verdict: Look into. If the next run that reads the organization repeats it, contact Anthropic support once.

**Third control.** The newest activity is `lapsed` with `accepted_risk`. The attestation still shows, bearing the earlier activity's time, with `state` `check_passing`. Verdict: Match. A `state` of `setting_changed`, or a `null` attestation, would match too.

**Fourth control.** A `cleared` activity is newer than the `attested_at` of an attestation that is still present, and another activity was stored at almost the same time. Verdict: Expected, since near-simultaneous changes can be stored in either order. Lacking that second activity, the verdict would be Look into, with one contact to Anthropic support.

**Fifth control.** Nothing is stored, `attestation` is `null`, and `status` is `passed`. Verdict: Match. The same entry after a `cleared` activity would also match; in both cases the exception is `status` `failed` with a `null` `current_value`.